The `vault_ids` field in Claude Managed Agents (beta) is a create-time setting of a session, which is one run of a saved agent config. It is supplied when the session is created, as in this Python SDK call with the value elided and other arguments omitted:

```python
session = client.beta.sessions.create(agent=agent_id, vault_ids=...)
```

`sessions.update()` can change `tools` and `mcp_servers` on a running session, but it cannot add `vault_ids`.